**Q: New admin here. Projects aren't shared in Claude Desktop on Claude for Government, so I assumed skills are every-person-for-themselves too. Is there any way to hand the same ones to a whole group?**

There is. Claude for Government administrators can give people a common set of skills by adding those skills as a plugin in the admin portal. You have two scopes: everyone in the tenant, or everyone in one organization.

Your assumption is right about projects. Conversations, projects, and files are stored on each user's device in Claude Desktop, so projects aren't shared between people. Skills added as a plugin by an administrator do reach the whole group. The admin portal is in the browser, at your Claude for Government address followed by `/gateway`.